A filename such as `../../app/config.txt` would place a file outside the intended folder if an application wrote it to disk unchanged, which is a path traversal attack. Files downloaded from the Claude API's code execution tool, where Claude runs code in a sandboxed container, always need their names cleaned before saving, and they should go into a directory dedicated to output. The cleaning function is `os.path.basename()` in Python, or `path.basename()` in TypeScript. The Python version:

```python
import os

filename = "../../app/config.txt"
safe_name = os.path.basename(filename)  # "config.txt"
target = os.path.join("claude_output", safe_name)
```